**Q: Is the `tools` parameter in a Message Batches request only worth using if I have real functions to call? Mostly I just want JSON in a fixed shape.**

It suits both purposes. Tools defined in a batch request's `params.tools` serve workflows that run client-side tools and functions, and they also apply more generally whenever you want Claude to produce a particular JSON structure. Each tool definition has an `input_schema`, the JSON schema for the `input` that Claude produces in a `tool_use` content block. A tool whose schema requires a string property `ticker`, for instance, can yield a block containing `"input": {"ticker": "^GSPC"}`. If structure is your goal, you describe the shape you want in `input_schema` and read the JSON from that `input` field.